**Why an archived vault is missing from the list**

An archived vault does not show up in a plain vault listing from the Claude API. This is the default behavior of the beta List Vaults endpoint, which leaves archived vaults out unless the caller asks for them. To see them, add a boolean to the query string of `GET /v1/vaults` and give it the value `true`. That boolean is `include_archived`, which is optional and treated as `false` when absent.

```
GET /v1/vaults?include_archived=true
```